**Glossary for live tailing of Claude Managed Agents sessions in Go**

These terms describe the loop that a Go SDK client runs on the beta sessions event stream after it reconnects mid-session.

**Tail.** To read live events with `stream.Next()` and `stream.Current()`. When the loop exits, the client checks `stream.Err()`.

**Seen set.** A `map[string]struct{}` of event IDs, first filled from the listed history. Each live event is tested against it, skipped when present and added when new, before the `event.AsAny().(type)` dispatch.

**Agent message.** The `anthropic.BetaManagedAgentsAgentMessageEvent` case. Its text is spread over `event.Content`, so the client prints `block.Text` for each block.

**Idle event.** `anthropic.BetaManagedAgentsSessionStatusIdleEvent`. Being idle alone does not end the loop; `event.StopReason.Type` decides.

**`requires_action`.** The stop reason meaning that the session waits on the client. The loop keeps streaming, and each paused call is answered at its own event. Every other stop reason ends the tail.

**Paused call (`ask`).** A tool call awaiting an allow or deny confirmation. It survives a reconnect, so an `ask` in the history that lacks both a confirmation and a result still needs an answer.

```go
tail:
for stream.Next() {
    event := stream.Current()
    if _, seen := seenEventIDs[event.ID]; seen {
        continue
    }
    seenEventIDs[event.ID] = struct{}{}
    switch event := event.AsAny().(type) {
    case anthropic.BetaManagedAgentsAgentMessageEvent:
        for _, block := range event.Content {
            fmt.Print(block.Text)
        }
    case anthropic.BetaManagedAgentsSessionStatusIdleEvent:
        if event.StopReason.Type != "requires_action" {
            break tail
        }
    }
}
if err := stream.Err(); err != nil {
    panic(err)
}
```

**Labelled break.** `break tail` leaves the `for` loop, whereas a bare `break` in Go would leave only the `switch`.